The Adversity Response Planning skill, part of Anthropic's Bio-Research plugin, gives six reasons why adversity in research is inevitable. Technology doesn't work as advertised. Biological assumptions prove false. The researcher gets scooped by someone else. A key collaborator leaves. Funding runs out. Results don't support the hypothesis. The skill offers this list among its key concepts, under the heading "Why Adversity Is Inevitable".